The same garden-design assistant will ship on two clouds, and its builder assumes that Claude handles reasoning from earlier turns identically everywhere.

He needs to check preserved thinking, which determines whether Claude can use a thinking block that the code sends back from a previous turn. Only select models have it, and the set varies by platform. In the Messages API, for example:

* Claude Sonnet 5.6 has it on Microsoft Foundry (hosted on Azure). On Amazon Bedrock it isn't listed, although it is on Amazon Bedrock (bedrock-runtime).
* Claude Mythos 5.2 has it on the Claude API, but it isn't listed for Claude Platform on AWS.
* Claude Opus 5.5, Claude Sonnet 5.5, and Claude Haiku 5.5 have it on every supported platform.

He should confirm each model and platform pair before choosing, and any of those last three models covers both clouds.